# Decision guide: which agents may a Managed Agents coordinator use?

This guide covers Claude Managed Agents (beta) coordinators on the `multiagent_20261001` type. A coordinator is the agent that delegates work within a session. It can draw on a roster, meaning agents listed for it in advance, and on inline agents, meaning agents that it defines itself. Dynamic workflows, in which the agent starts a run for work with many pieces, have their own settings for which workers take part.

**The coordinator may define its own helpers.** Nothing needs changing. `subagents` is enabled by default, with `subagents.inline_agents` enabled inside it.

**Only rostered agents, with workflows off.** Disable the nested option and leave `subagents` itself on. The roster keeps working, and delegation to self-defined subagents stops.

**Only predefined agents, with workflows on.** The `subagents` change is necessary but covers only part of the problem. Make the matching change under `workflows`, and name the permitted workers in `workflows.predefined_agents`. Workflows are on by default for this type, so this case applies unless they were disabled.

**No subagents of either kind.** Disable `subagents` as a whole, which turns the roster off too.

| Goal | Setting |
|---|---|
| Roster kept, no self-defined subagents | `subagents.inline_agents` set to `{"type": "disabled"}` |
| The same restriction in workflow runs | also `workflows.inline_agents` set to `{"type": "disabled"}`, with workers in `workflows.predefined_agents` |
| Roster and self-defined subagents both off | `subagents: {"type": "disabled"}` |
| No workflow runs | `workflows: {"type": "disabled"}` |

The first and third rows look alike, and they differ in whether the roster survives.